# Design note: list endpoints and caching after MCP sessions

This note covers the list endpoints of the Model Context Protocol (MCP), which are `tools/list`, `resources/list` and `prompts/list`, as SEP-2567 (created 2026-03-11, Final) analyzed them.

## Behavior under sessions

Session-based MCP permitted all three endpoints to give different answers as a session progressed. Consider a database server that offers a `connect_database` tool. After that tool had been called, `query` and `list_tables` could start appearing in `tools/list` results. SEP-2567 calls this category "mutable list endpoints".

## The cost

Uncacheable list endpoints across session boundaries are one of three constraints that SEP-2567 attributes to the session abstraction. The other two are fixed cardinality and undefined lifetime. The proposal's position is that these constraints bought nothing in return, since explicit identifiers are able to serve application state.

## What removal of sessions changes

SEP-2567 moves cross-call state into explicit state handles, which are server-minted identifiers that the model passes along in later calls. It names three results. List endpoints can be cached across what were formerly session boundaries. The model chooses which state is shared and which is isolated. Agent orchestrators are free to share application state or withhold it as the work requires.

## Scope

Mutable list endpoints and application state are the only two session-bound categories that SEP-2567 takes on directly. It identifies three more and leaves them to other SEPs: negotiated capabilities and protocol version, the intermediate state of elicitation and sampling, and resource subscriptions.

SEP-2567 does not reflect protocol changes made after its finalization, so authoritative rules for list endpoints come from the current MCP specification and its changelog.